**Q: After an update, our users started seeing a prompt in Claude Desktop about importing earlier sessions. We didn't configure a banner. How do we hide it?**

The prompt comes from a default that changed in Claude Desktop v18.57950.1 (2026-12-08). The managed setting behind it is `claudeAiImport.bannerBehavior`. As of that release, when the setting is unset and import is on, Claude showed the import prompt on finding earlier sessions on the device. Three conditions combine here: `bannerBehavior` has no value, import is turned on, and the device holds earlier sessions.

Set `claudeAiImport.bannerBehavior` to `off` to keep the prompt off. If you want users to be offered the import, leave the setting unset with import on.